# Design note: installing a mod in Claude Code sessions that run on an API key

**Context.** A small team plans to install a Claude Code mod that handles the `tool.check` event, meaning it gives an answer on Claude's tool calls. The team has no managed settings and no `managed-mcp.json` file. Members have a Team `/login` stored, but these sessions run on an API key.

**Does this setup load the built-in guard by default?** The guard loads by default given managed settings, a `managed-mcp.json` file, or a Team or Enterprise `/login` acting as the session's credential. None applies here. A stored login doesn't count when the session authenticates with an API key instead, and the same is true of a long-lived `CLAUDE_CODE_OAUTH_TOKEN`.

**What the mod can do in this setup.** It can approve a call that a `PreToolUse` hook blocked, along with some calls refused by a deny rule. Calls it approves can bypass the prompt from an ask rule, a `PreToolUse` hook, or `permissions.blockReadsOutsideWorkingDirectories`. They can also bypass a `--permission-prompt-tool` or an Agent SDK `canUseTool` callback.

Permission modes add their own outcomes in this setup:

- In auto mode, where a classifier reviews actions in place of the user, an approved call can run with no classifier check.
- In `dontAsk` mode, the mod can approve a call that only the mode would deny.
- In plan mode, the mod can't approve anything that isn't read-only, such as a file edit or a shell command that writes.

**Separate warning.** Those points concern calls that Claude makes. For a tool call that the mod makes itself, the team shouldn't rely on a permission rule to stop it.